A graduate student named Priya is studying how neighborhood restaurants present themselves online. She needs orderly records from map results, social media posts and search pages, and she wants to know whether one family of tools can reach such different places.

Apify, which is offered as a plugin in the Claude marketplace, says that its tools can. Apify calls these tools Actors. According to its listing, Actors can be used to extract structured data from social media, e-commerce, search engines, maps, travel sites, "or any other website." Three of those named categories, maps, social media and search engines, are exactly the ones Priya's project depends on.

The term matters when she reads the plugin's tool list. A name such as `search-actors` or `get-actor-run` refers to these Actors, Apify's tools for scraping, crawling, data extraction and web automation.